`desktop.tool_result(tool_use)` answers a single computer `tool_use` block when you use a computer toolset in the Anthropic Python SDK without the tool runner. Here `desktop` is an instance of your `BetaAbstractComputerToolset20260801` subclass, passed in the `tools` of `client.beta.messages.create()`, and `message` is the reply. A refusal or failure is returned as an `is_error` result, after which your loop must not run the turn's later computer actions.

```py
uses = [b for b in message.content if b.type == "tool_use" and b.toolset_name == desktop.toolset_name]
results = []
for use in uses:
    if results and results[-1].get("is_error"):
        results.append({
            "type": "tool_result", "tool_use_id": use.id, "toolset_name": use.toolset_name, "is_error": True,
            "content": "Not executed: an earlier computer action in this turn failed.",
        })
    else:
        results.append(desktop.tool_result(use))
```